An accountant at a trading firm wants all outgoing gas payments from one Ethereum wallet merged, and he wonders whether he must also restrict by contract method, amount and transaction type. According to the `tres-rollup-rules` skill in the TRES Finance plugin for Claude Code, usually not. Four key fields (wallet, asset key, platform and direction) plus `fees` fully define most rollup rules, the rules that merge repetitive sub-transactions into one periodic entry:

```json
{
  "internalAccountId": 123,
  "assetId": "ethereum_native",
  "platform": "ETHEREUM",
  "balanceFactor": "OUTFLOW",
  "fees": "ONLY"
}
```

A narrowing filter (methodIds, amount bounds, counterparty or `subtxType`) belongs in a rule only when it sharpens a heterogeneous group, one that mixes different kinds of activity. The skill says many good rules use none, and that `subtxType` in particular is optional and should not be added reflexively.